At 9 a.m., an engineer at a grocery wholesaler saves a new encryption setting for the workspace behind the buyers' supplier-email drafter, which is in constant use. She starts a status update announcing that the company's key now applies.

The announcement may be early. In Enterprise Frontier Safeguards (EFS), in beta on Claude Platform, a customer-managed key is one that you create in your own key management service, register with Anthropic, and select under **Encryption key** in the Claude Console. On a workspace that already serves traffic, the key can take up to a day to take effect after you save. Her update should allow for that day.

The delay is not a chance to reconsider. Attaching a key is permanent, and it turns off some features, so the limitations of customer-managed keys need to be read before saving.